**Q: A colleague told me most companies still haven't seen any financial return from AI agents. True?**

The 2026 State of AI Agents Report on claude.com found otherwise. Asked whether their investment in AI agents had already delivered measurable financial impact, 80% of respondents agreed, 14% were neutral and 6% disagreed. Agreement was highest among mid-market companies at 83%, with enterprises at 79% and startups and SMBs at 72%. These are respondents' own assessments of their organizations' results. The report's reading is that this ROI isn't speculative and that most organizations surveyed were seeing concrete business value from their deployments.